**What is the Glean listing in the Claude marketplace for?**

Glean is a connector in the Claude marketplace, and its purpose is to bring enterprise context to Claude and to other AI tools. The listing's tagline reads "Bring enterprise context to Claude and your AI tools." The connection runs through Glean's Remote MCP server, so Claude reaches an organization's information by calling the tools that this server exposes. The listing names more than Claude as the audience: it refers to "your AI tools" and to other MCP-enabled applications, meaning applications that can connect to an MCP server. The page offers an "Add to Claude" button for adding the connector.